"Deliveries-as-code" is an agentic system for tuning how work gets routed, devised by Brandon Fuller, CTO of ABC Legal. It started at Docketly, ABC Legal's 50-person sister company, which organizes its work around deliveries, each with its own ruleset for routing and handling. According to Anthropic's August 17, 2026 story on ABC Legal's use of Claude Managed Agents, all 145 or so of those rulesets are single YAML files in git rather than records in an admin screen. Tuning a delivery therefore means editing a file and opening a pull request.